**Q: Someone told me `AsyncAnthropic` is locked to one HTTP library. Can it run on aiohttp?**

It can. The async client of the Anthropic Python SDK uses the httpx2 backend by default, and an aiohttp backend is available for high-concurrency async workloads. Switching takes two steps. First install `anthropic[aiohttp]`, which is the SDK package with its aiohttp extra. Then pass a `DefaultAioHttpClient` instance as `http_client`:

```python
from anthropic import AsyncAnthropic, DefaultAioHttpClient

async with AsyncAnthropic(http_client=DefaultAioHttpClient()) as client:
    ...
```

Both names are imported from `anthropic`. Your Claude API calls go inside the `async with` block, in place of the `...`. If you omit `http_client`, the client stays on the default httpx2 backend.